A shipyard's engineer is building the list of trusted certificates after a token for its Claude Enterprise MCP tunnel leaked. Two Helm installs live in one cluster, a Docker Compose install has been switched off since spring, and a second host was added later. He plans to query the busy install and skip the rest.

That list would fall short. The certificate authority (CA) fingerprint has to be printed for each install of the tunnel. Stopped installs count, and so do installs that share a cluster or host. On Helm, each one is queried with its own name and cluster context. On Docker Compose, each uses its own deployment directory.

The added host uses its first host's CA. The shipyard therefore prints both Helm fingerprints and the fingerprint of the stopped Compose install, then moves on to any other CA that a proxy might still serve.